**The running release's `issuer_url` in an HTTPS cutover**

The `issuer_url` of the release that's currently running is the one to edit first when you move an identity provider to HTTPS for a self-hosted Claude Managed Agents upgrade from 0.17.0 or earlier. Make that edit at the same moment the provider changes its `iss` claim. For as long as the two values disagree, the server rejects every token from that provider. Once they match, put the identical `issuer_url` into the new release's settings.